A policy lead at an online apparel seller has been told to write the rulebook for the company's AI projects without slowing experiments to a crawl. Anthropic's Enterprise AI Transformation Guide for Retail frames the task the same way: retail AI governance must address privacy regulations and consumer protection standards while enabling rapid experimentation and innovation. According to the guide, the framework should cover four areas: customer data privacy (including regulations such as GDPR and CCPA/CPRA), brand safety, accessibility, and advertising standards. It advises working with the legal team to define requirements specific to the retailer's own markets and jurisdictions. It also recommends maintaining audit trails that show consent status when personalizing experiences.